**Remove RBAC Group Member (Claude organization API)**

`DELETE /v1/organizations/rbac_groups/{rbac_group_id}/members/{user_id}` is the Remove RBAC Group Member endpoint in the Claude platform's organization API. It removes the User given by `user_id` from the RBAC Group given by `rbac_group_id`. Groups with source type `"scim"` are provisioned by an identity provider, and their membership cannot be modified via the API.

```
DELETE /v1/organizations/rbac_groups/{rbac_group_id}/members/{user_id}
```